Retrieving a claude.ai chat, deleting content, or sending activity events on to downstream tooling are jobs for Anthropic's Compliance API, which security, legal, and compliance teams use for this work. A Claude Console customer can use it to read the organization's Activity Feed programmatically, just as a Claude Enterprise customer can. Content is a different matter: chats, files, projects, project attachments, and session transcripts are returned solely for Claude Enterprise data.